# Troubleshooting: a cached Claude API request took longer than the first one

**Symptom.** Prompt caching is enabled with `cache_control`, yet follow-up turns in a conversation take more seconds than the opening turn, which had no cache to read.

**Likely cause.** The later answers are longer. Prompt caching has no effect on the time Claude spends generating a response, so a request whose input is fully cached can still finish later than the request that wrote the cache. The Claude Cookbook prompt caching tutorial of August 14, 2024 attributed most of the latency left after cache setup to producing the output.

**Evidence.** The tutorial's multi-turn run on claude-sonnet-4-5 logged these values:

| Turn | Input prompt cached | Output tokens | Time |
|---|---|---|---|
| 1 | 0.0% | 22 | 5.79 s |
| 2 | 100.0% | 247 | 8.29 s |
| 3 | 100.0% | 293 | 10.14 s |
| 4 | 100.0% | 300 | 9.53 s |

The quickest turn was the only one without a cache read, and its answer was a single sentence.

**What to check.**

- Look at `response.usage.cache_read_input_tokens`, the count of input tokens served from the cache. A large value means caching is working whatever the clock says.
- Confirm that the cache breakpoint, meaning the `cache_control` marker, moves to the latest user message on each turn. Doing so kept close to 100% of input tokens cached after turn 1 in the run above, and the next user message was read nearly instantly.
- Compare `response.usage.output_tokens` between the requests being timed. Elapsed times say little about caching when one answer has 22 tokens and another has 300.